API version `2026-10-21` of the Claude API comes with SDK releases that put the API key in `Authorization: Bearer <key>`, where earlier releases used `X-Api-Key`. In the Python, TypeScript, Go, PHP and Ruby SDKs, code that set or removed `X-Api-Key` on an individual request has to be revised during the upgrade. For Python, TypeScript, Go and PHP, writing a second key into `X-Api-Key` leaves the client's own key in place, and the request carries both.

```text
# Before
X-Api-Key: <key>

# After
Authorization: Bearer <key>
```